# Postmortem: a research agent lost its history after trimming

**System.** A Python research agent called `claude-opus-5-6` through the Claude Messages API with threshold compaction enabled. This beta feature (`betas=["compact-2026-01-12"]`, edit `compact_20260112`) has the API summarize older context at a token threshold and return the summary in a `compaction` content block.

**What happened.** To shrink request payloads, we discarded our stored messages whenever a response contained that block:

```python
if any(block.type == "compaction" for block in response.content):
    messages = [{"role": "assistant", "content": response.content}]
else:
    messages.append({"role": "assistant", "content": response.content})
```

In one session the block arrived with `content` equal to `None` (`null` in JSON). The agent's next request held neither the earlier messages nor a summary of them.

**Cause.** A null `content` says that no summary was generated. The API ignores such a block and compacts nothing, so the original messages were still needed when we deleted them.

**Second defect found in review.** Dropping compacted messages and sending only the `compaction` block onward is a permitted approach, but it has another exception besides the null case. With async tools, a tool call can still be running at the point where the block appears, so trimming is not always safe. This agent uses async tools.

**Fix.** We removed the trimming branch and now always append:

```python
messages.append({"role": "assistant", "content": response.content})
```

The API ignores every content block that comes before a `compaction` block with a summary, so it removes the compacted content without help from us. Retaining the full list is also the only option that is always safe with async tools, and it preserves the history when a block comes back empty.